**My `PermissionRequest` hook approves shell commands in Cowork cloud sessions running in auto mode. Lately the prompts just sit there. Shouldn't the hook's approval be enough?**

It isn't enough anymore. Claude Code 2.1.299 (October 14, 2026) changed auto mode in Cowork cloud sessions so that a `PermissionRequest` hook, which answers permission prompts, can no longer approve shell commands or subagents. Those prompts wait or are denied.

That release also changed Claude in Chrome in Cowork cloud sessions outside auto mode. When the safety classifier flags an action on an approved site, you are now asked about it, where earlier the action was refused. This newer behavior doesn't hold when managed settings apply.